Picture an application already running on Claude Opus 5.6, with prompts optimized for that model and performance evaluated against its requirements. The developer now wants it to be more efficient. Lowering the effort level is one thing to try, since effort exchanges intelligence for speed and cost, and switching to a more efficient Claude model is another. This refinement is the fourth step of the capability-first approach to choosing a Claude model.